Spans exported to an Anthropic telemetry destination can carry content, meaning model prompts and responses along with tool inputs and outputs. A destination may cap how many bytes of that content fit in a single span, and the API cuts longer content down to the cap ahead of delivery. Where only the API's own maximum applies, the cap reads as `null`. The Anthropic Terraform provider reports it in the `anthropic_beta_telemetry_destinations` data source as `items.traces.max_content_bytes`.